**Custom tools as an alternative to an MCP tunnel**

Custom tools served by your worker can stand in for an MCP tunnel in Claude Managed Agents (beta). The option applies to self-hosted sandboxes, where a worker process on your own infrastructure runs the agent's tool calls. A tunnel is how Anthropic reaches MCP servers in your network. To go without one, wrap the MCP server as custom tools and let the worker serve them.